The compiler rejects one line in a beekeeping supply shop's product-question bot, written with the Anthropic C# SDK. The developer wanted a quick diagnostic listing of Claude models and typed this:

```csharp
await foreach (var m in client.Models.List()) { Console.WriteLine(m); } // does not compile
```

The cause is the return type. `client.Models.List()` hands back a `Task<ModelListPage>`, and a `Task<...Page>` is not async-enumerable, meaning `await foreach` cannot iterate over it. This is a common compile error with the SDK. The task must first be awaited, which produces a page object, and only then can iteration begin:

```csharp
var page = await client.Models.List();
foreach (var m in page.Items) { Console.WriteLine(m); }
```

That loop prints the models on one page. To go through every page, write `await foreach (var m in page.Paginate()) { ... }` on the awaited page instead.